`claude-api`, the Agent Skill with reference material for the Messages API and Claude Managed Agents (beta), is distributed in two ways. It is bundled with Claude Code, where it needs no installation. It is also published in the open-source Anthropic skills repository at github.com/anthropics/skills, and from there it installs into any environment that supports Agent Skills:

```bash
npx skills add https://github.com/anthropics/skills --skill claude-api
```